**Is my model on the list?**

An application running `claude-sonnet-5-5` or `claude-sonnet-5-6` uses a model supported for API-side retries of refusals. The same holds for the Opus models `claude-opus-5`, `claude-opus-5-5` and `claude-opus-5-6`, and for the Mythos models `claude-mythos-5-1` and `claude-mythos-5-2`. The Fable family adds `claude-fable-5`, `claude-fable-5-1` and `claude-fable-5-2`. Together these ten IDs form the supported model list of server-side fallback, the beta feature of Claude Platform that retries a refused request on another model and returns one response.